Durable checkpoint storage is a prerequisite for verifying the Access Transparency transparency log (beta), which you read through the Compliance API. A checkpoint is a signed statement committing to all entries so far, and the verifier saves the most recent one that it verified. With that saved copy, the claim "the log is consistent today" becomes "the log has been consistent since you started watching." Schedule verification at least once a day. Running it every hour is also reasonable.